Mechanics in an aircraft hangar ask a tablet app for step-by-step troubleshooting plans. Claude Fable 5.2 writes the plans they want, but the text arrives slowly, and the developer has begun cutting answers short to reduce the wait.

Fast mode addresses output speed without changing the model. It launched on November 9, 2026 for Claude Fable 5.2 and Claude Mythos 5.2, offering up to 2.5x faster output. The figure was an upper bound, and fast mode was billed at premium pricing, so the developer should weigh the cost against the shorter wait.

It applied to Messages API requests on the Claude API, Claude Models on Google Cloud (Anthropic managed), Claude Models on Google Cloud (Google managed), and Microsoft Foundry, where it came as a separate deployment. Claude Mythos 5.2 itself was available only to organizations verified through Anthropic's verification programs.